A cycling club volunteer has old handheld footage of a race, wobbly throughout and smeared whenever the riders pass. She hopes that enlarging it to 4K will also steady the picture and clear up the streaks.

It will not, according to the QuickDesign skill. The skill describes its Topaz model, `topaz-video-upscale`, as purely a resolution upscale, and it lists this limit among the model's gotchas: the upscale does not help with motion blur or shake. Any motion artifacts already in the footage stay in the output. The skill does count older or lower-resolution footage as a valid reason to upscale before publishing, so the volunteer can still get a higher-resolution file, but the wobble and the blur from the original recording will remain in it.